The `clean_gone` command in the commit-commands plugin (anthropics/claude-plugins-official) attaches a note to its first step, which lists local branches:

```bash
git branch -v
```

According to that note, a branch printed with a '+' prefix has an associated worktree. Such a branch must have its worktree removed before the branch itself is deleted. The note matters for this command because its task is deleting [gone] branches, those removed on the remote that still exist locally.